A region configured for the 5.5 models on Google Cloud's Agent Platform carries over to Claude Opus 5.6 and Claude Sonnet 5.6 as of Claude Code 2.1.354. Where that region doesn't have the 5.6 models, Claude Code stays on 5.5. The carry-over has one exception: it doesn't apply when the user has set `VERTEX_REGION_CLAUDE_5_6_OPUS` or `VERTEX_REGION_CLAUDE_5_6_SONNET`.